**Q: People keep telling me a Claude feature is greyed out. Can I tell from their screen whether it's the org toggle or their role?**

For capabilities on Claude Enterprise plans, the message distinguishes the two. A feature disabled at the organization level appears greyed out or hidden with "This feature is disabled for your organization." A feature that the member's roles don't grant also appears greyed out or hidden, but with "Contact your admin to request access to this feature." In the first case, an Owner or Primary Owner has to enable it for the organization, because no custom role can grant a feature that's off there. In the second, any one of the member's custom roles granting the feature gives access.